At a community radio station, Claude drafts the links that presenters read between songs. The producer wants to see how far the prompt has drifted from the original, while the developer only wants last night's edit. Both have been comparing files by eye.

The hillclimb report serves both. In `state.json` (schema `hillclimb/v2`), each variant, meaning a version under test, can carry `diffs` with two lists:

```ts
diffs?: {
  incremental: [{ rel_path: string, unified_diff: string }],
  cumulative:  [{ rel_path: string, unified_diff: string }],
}
```

`cumulative` compares vN with the baseline and is recomputed from snapshots, which answers the producer. `incremental` compares vN with vN-1 and comes from `change.patch`, which answers the developer. Every entry pairs a relative path with its unified diff. The reason for the edit goes in the variant's `change_rationale`, a markdown string rendered above the diffs.